Per-request context has two possible positions in the Claude Commerce Agents repository (anthropics/commerce-agents). It follows the user's message on each turn as a system message, or, on earlier models, it becomes a second system block. Cache breakpoints are set on the static system block, on the tool array and on the newest persisted message. Both placement decisions are made in one module of the shared `commerce_common` package, `prompt_assembly.py`.